**Are `created_by` and `redacted_by` on a Claude API memory version plain strings, like a name? My parser treats them that way.**

They are objects in Anthropic's example, so a string parser will not fit. A memory version is one entry in a memory's history, and the example response of the beta Redact a Memory Version endpoint (`POST /v1/memory_stores/{memory_store_id}/memory_versions/{memory_version_id}/redact`) includes these fields:

```json
{
  "created_at": "2019-12-27T18:11:19.117Z",
  "created_by": {
    "session_id": "x",
    "type": "session_actor"
  },
  "redacted_at": "2019-12-27T18:11:19.117Z",
  "redacted_by": {
    "session_id": "x",
    "type": "session_actor"
  }
}
```

Both objects there have a `type` of `"session_actor"` and a `session_id`. The companion fields `created_at` and `redacted_at` are timestamp strings. The values shown, such as `"x"`, are placeholders.